Thinking block compatibility between Claude Fable 5 and Claude Fable 5.2 is one-way. Thinking blocks hold a model's reasoning and are passed back on later turns. The newer model reads the older model's blocks, which means a conversation begun on `claude-fable-5` and continued on `claude-fable-5-2` retains what was reasoned earlier. The reverse does not hold: Claude Fable 5 is unable to read blocks from Claude Fable 5.2, and the API drops them on such a switch.